**Suppressing the original prompt from two hook events**

Two hook events in the Claude Agent SDK for TypeScript accept output for suppressing the original prompt. `UserPromptSubmit` offered it first. The gap closed in release 0.3.238, when `UserPromptExpansion` hook output gained the same field under the same name. In both hook events, the field to look for is `suppressOriginalPrompt`, and for `UserPromptExpansion` it dates from 0.3.238.